**`-addext` and `data/tls.ext`: two ways extensions are set**

`-addext` sets the CA's extensions, and `data/tls.ext` supplies the server certificate's, in the manual install of MCP tunnels on Claude Platform (research preview). Spelling out the CA extensions means distro `openssl.cnf` defaults don't affect the result. The CA flags on `openssl req -x509` are:

```bash
-addext "basicConstraints=critical,CA:TRUE" \
-addext "keyUsage=critical,keyCertSign,cRLSign" \
-addext "subjectKeyIdentifier=hash"
```

The server certificate's file contains:

```
subjectAltName = DNS:${TUNNEL_DOMAIN},DNS:*.${TUNNEL_DOMAIN}
authorityKeyIdentifier = keyid,issuer
extendedKeyUsage = serverAuth
```